Priya runs paid social for a small skincare brand. Her ads run on Meta, and each Monday she wants to ask plain questions about them in a chat with Claude instead of copying numbers out by hand. She also wants to see what rival brands are advertising.

The Claude marketplace lists a plugin for this called Motion Creative Analytics, from Motion. Its tagline reads "Analyze your Meta ad creative & competitor ad libraries," where creative means the content of the ads themselves. According to Motion, the plugin connects Claude to a user's Meta ad data, and that link is what lets Claude work with Priya's own campaigns. She finds it at claude.com/marketplace/plugins/motion and selects the "Add to Claude" button, which opens in a new tab.